**A large tool catalog and valid thinking**

An agent on Claude Opus 5.5 ships many tools, most of which a given conversation never touches. Changes to `tools` normally fail the Claude API's prefix check, which invalidates a thinking block when the content before it differs from when Claude produced it. One kind of tool is left out of that comparison: a tool that stays outside Claude's context until something refers to it. The exemption lasts only as long as no reference has occurred, and it applies to tools marked `defer_loading: true`.